**Q: So WWT's first Claude launch in sales operations only automates the routine quotes, and people still handle the hard ones. Have I got that right?**

That matches how Greg Schloemann, VP in World Wide Technology's AI Transformation Office, described it in Anthropic's case study. "Claude is starting to change how our Sales Ops team spends its time," he said. "With our initial launch, we're automating routine quotes, which frees our advisors to focus on the complex, high-value work that needs a human touch." Sales Ops, or sales operations, is the group that owns the quoting process at World Wide Technology (WWT). Even for routine quotes, the Claude automations prepare the quote for an advisor's review.